A sports analytics product leans on many Claude API capabilities: running calculations, calling the product's own functions, showing answers as they are generated, processing bulk jobs, reusing uploaded files and cutting the cost of a long repeated prompt. Before moving billing to AWS, the lead developer wants to know what she would have to rebuild.

Claude Platform on AWS supports each item:

- The code execution tool runs code in Anthropic's managed sandbox.
- All tool use capabilities are available.
- SSE streaming delivers real-time responses.
- Batch processing serves high-throughput workloads.
- The Files API uploads and references files across requests.
- Prompt caching offers the 5-minute TTL, the 1-hour TTL and automatic caching.

Her reasoning settings transfer too. Adaptive thinking, the effort parameter and extended thinking take the same parameters as on the Claude API, with extended thinking limited to models that support it.